# Troubleshooting Claude Managed Agents sessions: failed archives and dropped streams

These entries cover the Python SDK's `client.beta` calls. A session is one run that binds an agent (reusable config) to an environment (container template).

## Archiving a session returns a 400 right after streaming

**Cause.** The stream delivered `session.status_idle`, but the session record's `status` briefly still says `running`.

**Fix.** Wait for the status to settle, then archive. The Claude Cookbook's `utilities.py` provides `wait_for_idle_status` for this.

```python
from utilities import wait_for_idle_status

wait_for_idle_status(client, session.id)
client.beta.sessions.archive(session.id)
client.beta.environments.archive(env.id)
client.beta.agents.archive(agent.id)
```

## Completed work still shows in lists and counts against quotas

**Cause.** The session, environment or agent was never archived.

**Fix.** Archive it with the calls above. That marks the resource as finished, tears down a live container if there is one, stops it counting against workspace quotas and hides it from default list views.

## The event stream died partway through a turn

**Cause.** `client.beta.sessions.events.stream` depends on a long-lived server-sent events (SSE) connection. The client process must stay alive for the entire turn, and it can't pause and resume across gaps. A network blip at the wrong moment drops the stream, with no clean way to recover your position.

**Fix.** If this is production code, the agent may run for minutes and your handler can't hold a connection open, move off streaming. Poll with `client.beta.sessions.events.list`, or rely on the `session.status_idled` webhook. The webhook's name ends in `idled`, unlike the `session.status_idle` event that appears among a session's events.